While listing the outbound destinations for a new container, a platform engineer named Tomas sees that the image runs the same program developers use in their terminals. He assumes the server process will report usage back to Anthropic and starts drafting a rule for that traffic.

The container runs Claude apps gateway, and its host process is indeed the Claude Code CLI, started as `claude gateway`. In that role it runs under the same third-party rules as Amazon Bedrock and Google Cloud's Agent Platform deployments, and it doesn't send telemetry to Anthropic. Tomas has no host-process telemetry to account for, provided the pinned version is v2.1.227 or later. Before v2.1.227, the host process sent startup telemetry and one `HEAD` request at boot. This covers only the gateway's host process. Developers' own CLIs have separate traffic and separate switches.